**Our gateway replaces upstream errors with a friendly standard message. That seems harmless, so can we keep it for Claude Desktop?**

Turn it off for this traffic. An LLM gateway for Claude Desktop on 3P (third-party) must forward the provider's status code and error body unchanged when the provider rejects a request, because sessions use those errors to recover from too-long errors and from rejected thinking blocks.

Where the provider's too-long error is the compaction trigger, the session compacts the conversation and retries only if that error reaches it unchanged. On models with preserved thinking, an unchanged rejection of thinking blocks lets the session remove the earlier thinking blocks and retry, and the user sees only the reply.